**I exported my `org:admin` token, but the Anthropic SDK seems to ignore it and use my old API key. What's happening?**

You probably have two credentials in your environment. When `ANTHROPIC_API_KEY` and `ANTHROPIC_AUTH_TOKEN` are both set, the Anthropic SDK sends the API key. The `ant` CLI makes the same choice.

To authenticate Claude Platform Admin API calls with an access token that has the `org:admin` scope, unset the key first and put the token in `ANTHROPIC_AUTH_TOKEN`:

```bash
unset ANTHROPIC_API_KEY
export ANTHROPIC_AUTH_TOKEN="<your org:admin access token>"
```

In Python, `anthropic.Anthropic()` then reads the token. The mix-up matters if the old key is scoped to a single workspace, because such keys don't work on the Admin API's workspace endpoints.